# Worked example: make Claude Code confirm that tests pass before it stops

A developer wants Claude Code to keep working until the unit tests are green. Checking that means running a command, so the job goes to an agent hook, an experimental hook type that starts a subagent with tool access. It attaches to the `Stop` event in a settings file:

```json
{
  "hooks": {
    "Stop": [
      {
        "hooks": [
          {
            "type": "agent",
            "prompt": "Verify that all unit tests pass. Run `npm test` and check the results. $ARGUMENTS",
            "timeout": 120
          }
        ]
      }
    ]
  }
}
```

**The prompt.** `$ARGUMENTS` is a placeholder that Claude Code replaces with the hook's JSON input.

**The permission.** The hook can run the tests only with an allow rule, such as `Bash(npm test *)`, so add one.

**The timeout.** The `timeout` value is in seconds. Without it, an agent hook gets 60 seconds (30 on `UserPromptSubmit`), compared with 30 seconds for a `prompt` hook. This configuration raises the limit to 120.

**The verdict.** The subagent has at most 50 tool-use turns and replies in the `"ok"` / `"reason"` format. The `impossible` field, which lets a prompt hook mark a condition as one that can never be satisfied, isn't supported for agent hooks.

**When the check runs.** `Stop` fires each time Claude finishes responding. If the user interrupts Claude, `Stop` doesn't fire, and the `Interrupt` event covers that case. An API error fires `StopFailure` in place of `Stop`. The test check is therefore skipped in both situations.

Because agent hooks are experimental and may change, a production workflow should prefer a command hook.